Before the changes dated November 2025 and February 23, 2026, a bot joining a meeting through the Zoom Meeting SDK had one mandatory credential, the JWT (JSON Web Token) signature that authenticates the app to the SDK. Adding a Zoom Access Key (ZAK) token, which identifies the bot as a particular Zoom user, was left to the developer. That baseline, "JWT signatures required; ZAK optional", opens the timeline in `bot-authentication.md`, the Meeting SDK bot authentication guide shipped with the Zoom plugin in Anthropic's knowledge-work-plugins repository on GitHub.